**Q: Operator here, self-hosted Claude Managed Agents, Keycloak as authorization server. For my scope test, which scope do I add and what should come back?**

Add the scope `roles`. Keycloak must respond with `invalid_scope`, and any other result means the test failed.

This scope test is one of the operator's tests that run before a Keycloak realm starts accepting workload authorization grants, which are the grants your deployment signs. During realm setup, the Keycloak administrator removes every client scope except `basic` from the deployment's client. `roles` is one of two scopes, along with `web-origins`, that sit on the second page of that list, so have the administrator look there if your test doesn't return `invalid_scope`.